**Q: After I strip the IPv6 lines out of `egress.gateway.internalCIDRs`, am I done? Kubernetes, self-hosted Claude Managed Agents 0.17.0 heading to 0.20.0.**

Half done. Deleting the IPv6 entries is required, because the chart refuses them when you upgrade from 0.17.0 or earlier. There's also a connectivity check: confirm that the egress gateway can reach each of these without that list:

* the Kubernetes API
* DNS
* your self-hosted Claude Managed Agents server

"Without that list" means that the gateway's path to those three targets shouldn't depend on `egress.gateway.internalCIDRs`. Both steps apply to any Kubernetes deployment on 0.17.0 or earlier that sets this value.